**What are these `chan_` IDs in my Compliance API export?**

*They showed up among our projects, and I'd like to pull just their sessions. Can the same filter take our older project IDs?*

Those are projects from the new projects experience, in beta for Claude Enterprise organizations, which the Compliance API began covering on November 30, 2026. The project endpoints return them with IDs that start with `chan_` and with `is_coordinated` set to `true`. The remote session endpoints return their sessions.

To narrow the results, use the `project_ids[]` filter added to the remote session list on that date. It returns the sessions of the projects you name. It takes only the IDs of new-experience projects, so your older project IDs can't go in it.